September's Claude Code totals look far too small on the internal scorecard of a meal-kit delivery service. The developer behind it sent one request with the first of the month as its start date and assumed the reply ran through to today.

The Claude Code Analytics API aggregates data daily. Each request returns metrics for the single day named in the `starting_at` query parameter, a UTC date in YYYY-MM-DD format. This call, authenticated with a Console Admin API key, covers September 8, 2025 and nothing later:

```bash
curl "https://api.anthropic.com/v1/organizations/usage_report/claude_code?\
starting_at=2025-09-08" \
  -H "anthropic-version: 2026-10-21" \
  -H "x-api-key: $ANTHROPIC_ADMIN_KEY"
```

To fill a month, the scorecard's job has to request each date separately, changing `starting_at` every time, and add the results together.